A dental-supply reorder bot can no longer begin conversations, and each attempt gets a 400 error. The developer checks the bot's main model and finds that it is still supported, which leaves him stuck.

In Claude Managed Agents (beta), creating a session returns a 400 error when the agent version uses a retired model in either of two places: as the agent's own model, or as its advisor model. The advisor is a second model that the agent consults, and here it is the one that was retired.

He updates the agent to replace the retired model, making sure that the agent's model and the advisor form a valid pair. If the update changes the agent's own model, he resends the model settings that he wants to keep, such as `effort`, because omitted ones reset. His code pins an agent version when it creates sessions, so he also pins the new version.